**Q: I have one hosted MCP server and one that runs locally on my laptop. What does Claude Platform offer for each?**

The hosted server is a job for the MCP connector. It connects Claude to remote MCP servers so that Claude can call their tools, and you don't run an MCP client of your own.

The laptop server is a typical case for running your own MCP client, as is working with MCP prompts or resources. There the client-side MCP helpers are useful. These SDK helpers convert between MCP types and Claude API types, which saves you from writing that translation by hand. So use the connector for remote tools, and your own client plus the helpers for the local server.